Every Monday, a freelance web developer named Ines reruns the Claude Code install script to make sure she has the newest version. She installed it with the native installer (`curl -fsSL https://claude.ai/install.sh | bash`).

Her ritual is unnecessary, because native installations of Claude Code update themselves. Claude Code looks for updates at startup and periodically while it runs, then downloads and installs them in the background. A new version takes effect the next time she starts Claude Code.

She can also control the timing. The release channel decides whether updates arrive immediately (`"latest"`, the default) or on a delayed schedule (`"stable"`, typically about one week old). In `settings.json`:

```json
{
  "autoUpdatesChannel": "stable"
}
```

Choosing stable can move a native installation down to an older version. Auto-updates can also be disabled entirely.